**Basic operations on user profiles (Rust, beta)**

*What's the create/read/update/delete surface for user profiles on the beta client, and does every call hand back the profile?*

Three calls return the profile itself. In the Anthropic Rust SDK, `client.beta().user_profiles()` gives you a `BetaUserProfile` from each of these:

- `create(UserProfileCreateParams)`, which sends `POST /v1/user_profiles`
- `retrieve(UserProfileRetrieveParams)`, which sends `GET /v1/user_profiles/{user_profile_id}`
- `update(UserProfileUpdateParams)`, which sends `POST /v1/user_profiles/{user_profile_id}`

Listing and deleting have their own return types. `list(UserProfileListParams)` sends `GET /v1/user_profiles` and returns `Page<BetaUserProfile>`. `delete(UserProfileDeleteParams)` sends `DELETE /v1/user_profiles/{user_profile_id}` and returns `BetaDeletedUserProfile`.